**Q: Ran my fastest Claude app configuration three times over the eval. The baseline has one pass from earlier. Enough?**

You're short on the baseline side. When the goal of an eval hill-climb is cutting latency, three full passes are required for the configuration you keep and three full passes for the baseline it's compared with. A full pass means one run through the whole eval set.

The passes also have to follow the other latency noise rules: interleaved configurations, a fixed measuring client and path, and a fixed concurrency. An old baseline pass wasn't interleaved with your new runs, so time the two configurations together, three passes each, before reporting the difference.